**I have `fdis_...`, `svac_...` and `wrkspc_...` IDs from my EKS setup for the Claude API. Where does each one go in the federation rule?**

In a Workload Identity Federation (WIF) rule, the `fdis_...` value goes in `issuer_id` and identifies the cluster's issuer. The `svac_...` value goes inside `target`, naming the Anthropic service account that matching tokens map to. The `wrkspc_...` value goes in `workspace_id`:

```json
{
  "name": "prod-inference",
  "issuer_id": "fdis_...",
  "match": {
    "subject_prefix": "system:serviceaccount:inference:inference-worker",
    "audience": "https://api.anthropic.com"
  },
  "target": { "type": "service_account", "service_account_id": "svac_..." },
  "workspace_id": "wrkspc_...",
  "oauth_scope": "workspace:developer",
  "token_lifetime_seconds": 3600
}
```

The rule also takes a `name`, an `oauth_scope` and a `token_lifetime_seconds`. Here `workspace:developer` and 3600 are example values for those last two fields.